# Configuration review: long-context settings for Claude Desktop on 3P

A teammate proposed configuration changes for Claude Desktop on third-party (3P) behind an LLM gateway, aiming to give users the 1M context window. The reviewer's comments follow.

**Change 1: set `supports1m` on a model entry whose `name` is `sonnet`.**

Request changes. This gateway's model discovery returns full model IDs, and `sonnet` is a bare alias, so nothing matches. `supports1m` works only when `name` equals the model ID used by the picker. Copy the exact ID from the gateway's `/v1/models` response into `name`, or the 1M context window entry will stay missing.

**Change 2: set `prefer1m`, and test by looking for the 1M label.**

The setting is fine, and the test is wrong. When `prefer1m` or `modelPrefer1mContext` is set, a model with a matching `name` gets one picker entry and no **1M context window** label.

**Change 3: offer a routing alias as a model.**

Watch for sessions that compact, meaning that they summarize the conversation to shorten it, near 200K tokens. On a routing alias or any other model ID that sessions don't recognize, declare a larger window if the model accepts more. Add to the rollout notes that users need to relaunch Claude Desktop and start a new session afterward. If early compaction continues with `supports1m` set or the model marked, check whether the gateway accepts the header value.

**Change 4: runbook line for length errors.**

Split it into two cases. When a session shows `Prompt is too long` without `automatic compaction failed`, or shows the gateway's own request-too-large error, the first checks are the gateway requirements for usage fields and for error forwarding.